**Q: Which package do I pull in to write an MCP server in Go, and what's the import path?**

A: You want the Model Context Protocol (MCP) Go SDK. From inside your Go module, install it with:

```bash
go get github.com/modelcontextprotocol/go-sdk/mcp
```

The command is identical on macOS, Linux and Windows PowerShell. In your code, import the same path:

```go
import (
	"github.com/modelcontextprotocol/go-sdk/mcp"
)
```

The path ends in `/mcp`, and the SDK's types are referenced with that prefix, as in `mcp.CallToolResult`. In the MCP weather server tutorial, the `go get` step comes right after `go mod init weather`, and that tutorial requires Go 1.25 or higher.